**Numbered threats that point to code lines**

A finding is easier to check when it carries an identifier and a line reference. In a sample threat model written by claude-opus-4-7 through the Claude Agent SDK for Python, eleven threats are numbered T1 to T11, and the five code-level ones (T1 to T5) cite locations such as canary.c:8-9 or canary.c:27. Every row fills six columns: id, threat, surface, asset, impact and likelihood. This is the "Threats" table of the refined THREAT_MODEL.md shown in the Claude Cookbook's vulnerability detection agent recipe of April 22, 2026.